A client that lists a Model Context Protocol (MCP) server's resource templates in a user interface needs a label that end users can understand without knowing the domain's terminology. In a `ResourceTemplate` under schema version 2026-07-28, that label is the optional `title` field. Because a server may leave it out, the client should fall back to the identifier that every template must have, the one meant for programmatic or logical use: `name`.